`ce-project-tags-2026-10-09` is the beta header for the project tags feature of the Admin API. A project tag is a label that an organization attaches to a claude.ai project, made of a tag key such as `cost_code` and a value such as `CC-4410`, so that usage and cost can be grouped by the organization's own codes. The API lets the organization's systems set those values programmatically. It is in beta, and only eligible Claude Enterprise organizations can use it. A Claude Console organization breaks down cost by workspace with the Usage and Cost Analytics API instead.